Olu's end-of-session shell script starts `rsync` to copy build artifacts, and the copy occasionally hangs. He was about to write his own watchdog to hunt down leftover processes.

A Claude Code self-hosted runner (public beta on Team and Enterprise plans) already does most of this for a `post-session` lifecycle hook. When the hook exceeds `--post-session-hook-timeout-sec`, 60 seconds by default, the runner sends `SIGTERM` to the hook's whole process group and `SIGKILL` two seconds later. Workers that the hook forked, such as tar, rsync or git, end with the wrapper shell and don't survive as orphans.

One case escapes. The runner's supervision ends once the hook's stdio closes, so a worker that redirected its own output to a file and outlives the `SIGTERM` stage is beyond the runner's reach. Olu checks whether his `rsync` call redirects its output. If he raises the hook timeout, he raises the host's stop timeout too.